**Pricing to the right drawing revision**

A quote based on a revision that is about to be replaced prices the wrong part, and every quote must name the revision behind its price. Anthropic's claude-for-manufacturing plugin addresses both problems at intake. If the customer hints at an upcoming change, the intake form logs it as a risk to the quoted revision and cites what the customer said. If a drawing shows no revision, that gap is logged as well. Under the intake form contract, both of these drawing facts, when absent or doubtful, belong on the missing register (`missing_register`).